**Waiting for a batch before reading it**

At a university athletics department, a C# script submits match recaps to Claude as a group, sleeps for one fixed hour, and then assumes that the answers are ready. The developer dislikes the fixed sleep, which knows nothing about the job's real progress.

For the Message Batches API, where many requests travel as one batch, the Anthropic C# SDK pattern is a polling loop: pause, ask again, and stop once the status reads `"ended"`.

```csharp
while (batch.ProcessingStatus != "ended")
{
    await Task.Delay(TimeSpan.FromSeconds(60));
    batch = await client.Messages.Batches.Retrieve(batch.ID);
}
```

The loop starts from the `batch` returned by `client.Messages.Batches.Create` on an `AnthropicClient`. It waits 60 seconds per pass and assigns the result of `Retrieve` back to `batch`, so the condition tests the newest status. Once the loop exits, the script reads the recaps through `client.Messages.Batches.ResultsStreaming(batch.ID)`.